**Q: Rough estimate needed: one million uncached input tokens and one million output tokens on Claude Fable 5.2. What's the bill?**

It comes to $48: $8 for the input and $40 for the output. Anthropic quotes prices in USD per MTok (million tokens), and Claude Fable 5.2's full set is $8 / MTok for base input, $10 / MTok for writing a prompt prefix to the 5-minute prompt cache, $16 / MTok for writing one to the 1-hour cache, $0.20 / MTok for cache hits and refreshes (reading a prefix back from the cache), and $40 / MTok for output.

Claude Mythos 5.2 carries those same five rates. It is a limited availability model, though, open only to organizations verified through Anthropic's verification programs.